**Q: Saw `Nobody can read this process's stdout anymore` from a Claude Code self-hosted runner, and stdout has been silent since. Is the runner dead?**

It's still running. The line means that whatever was reading the runner's stdout is gone, so the runner stops writing there for the rest of its run.

Read stderr instead. While stderr is still open, this line and the runner's later status lines go there. That includes `[runner:fatal]` lines, which normally go to stdout with the rest of the lifecycle log. Runners belong to self-hosted environments, a public beta on Team and Enterprise plans that runs Claude Code cloud sessions inside your network.